At a large manufacturer, a technical writer has been told that the official rules for company wording are "somewhere on the wiki", which runs on Atlassian Confluence. According to the search strategies in Tribe AI's Brand Voice plugin for Claude Cowork, enterprises often store official brand documentation in Confluence spaces, and the plugin's discover-brand skill searches at three levels. At the space level, it looks for spaces named "Marketing", "Brand", "Communications" or "Sales Enablement", and for spaces labeled "brand", "style-guide" or "guidelines". At the page level, queries include "brand style guide", "voice and tone guidelines", "messaging framework", "content standards" and "editorial guidelines". At the template level, the queries are "email template", "proposal template" and "presentation template".